Slide images from an earlier rendering run can still be in the working directory when a deck is converted again. To clear those stale files, Anthropic's pptx skill (`skills/pptx/SKILL.md` in anthropics/skills) has Claude delete them before `pdftoppm` renders the PDF into fresh JPEGs. The command that does the deleting is:

```bash
rm -f slide-*.jpg
```